An engineer maintains a writing assistant whose streaming code was built for Claude's Text Completions format. After she points it at the Messages API, her handler misbehaves, because it assumes that everything arriving belongs to one continuous run of text.

The two formats differ in structure. A reference answer in the Claude Cookbook guide on retrieval augmented generation (July 2, 2024) states that streaming responses from the Messages API can contain multiple content blocks of varying types. A content block is one distinct piece of the response, such as text or a `tool_use` block. This makes Messages streaming more complex than Text Completions streaming.

Her handler therefore has to expect more than one block in a response and check what kind of content it is receiving. If she only needs the text, the same guide's evaluation set describes calling `client.messages.stream()` and iterating over `stream.text_stream`.